**Q: We run Claude Code on Claude Platform on AWS and heard `/advisor` is there now. I assume no advisor starts running on its own until someone chooses one?**

A: Correct. Claude Code 2.1.300 added `/advisor` on Claude Platform on AWS, and no advisor runs until you pick one. There are three ways to pick: the `/advisor` command, `advisorModel`, or the `--advisor` flag. Without one of those, having the feature available does not start an advisor. To turn it off, set this environment variable:

```bash
CLAUDE_CODE_DISABLE_ADVISOR_TOOL=1
```